**Security vulnerability reporting at Anthropic**

Anthropic, the company that makes Claude, calls the security of its systems and of user data its top priority. It also says that it appreciates the work of security researchers who act in good faith when they identify potential vulnerabilities and report them.

A researcher who finds a security vulnerability starts with Anthropic's Responsible Disclosure Policy. Anthropic asks researchers to review this policy, and the part that deals with sending in a finding is the section named "How to Submit a Report."

This route is one of two public reporting paths, and the paths handle different kinds of findings. Security vulnerabilities follow the Responsible Disclosure Policy. Model safety issues in Claude, a category that includes jailbreaks, prompt injections, and harmful outputs, go elsewhere: to the Model Safety Disclosure Program on HackerOne.

**Review questions**

*Which Anthropic document should a researcher read before reporting a security vulnerability?*
The researcher should read the Responsible Disclosure Policy, including its "How to Submit a Report" section.

*A researcher has found a jailbreak of Claude. Which path applies?*
A jailbreak is a model safety issue, so it belongs in the Model Safety Disclosure Program on HackerOne.

*What does Anthropic name as its top priority?*
It names the security of its systems and user data.